**`stop_reason.event_ids` after a reconnect**

`stop_reason.event_ids` on the latest `session.status_idle` event lists the tool calls to answer when you reconnect to a paused Claude Managed Agents (beta) session. In a session with async tools, the list can be incomplete. A call's `evaluated_permission` outcome still shows `ask` after you have approved it. For that reason, look through the session's events for your earlier `user.tool_confirmation` before sending another one.